**Why the first question of a session costs more**

Lucia's detection-rule editor, built at a verified organization, stores a 200,000-token rule library for reuse so that later questions to Claude Mythos 5 are cheaper. She notices that the request which first stores the library is billed above the normal input rate and suspects a bug.

This is the prompt cache write price. On Claude Mythos 5, putting tokens into the cache costs more than sending them as plain input, and the rate depends on the cache duration:

| How the 200,000 tokens are sent | Rate | Cost |
| :-- | :-- | :-- |
| Base input | $10 / MTok | $2.00 |
| 5-minute cache write | $12.50 / MTok | $2.50 |
| 1-hour cache write | $20 / MTok | $4.00 |

MTok means one million tokens. The premium is recovered on reuse, because reading cached tokens on Claude Mythos 5 costs $1 / MTok. Access to the model requires verification by Anthropic.